**Q: Quick check: a Zoom Video SDK session is basically a Zoom Meeting with a different front end, right?**

That belief is mistaken, according to the `zoom-video-sdk-react-native` skill in the Zoom plugin from the anthropics/knowledge-work-plugins repository. The first of its core notes reads: "Video SDK sessions are not Zoom Meetings and use session tokens."

Two points sit in that sentence. A Video SDK session is a separate thing from a Zoom Meeting, and it relies on session tokens. The skill links a Session Join Pattern example, at `examples/session-join-pattern.md`, which it labels a "tokenized join flow". For embedded or managed Zoom meeting flows, the plugin has a different entry point, the `/build-zoom-meeting-app` slash workflow.